You paste an image into Claude Code, get an image error, and then see the identical error on each message after it. On releases earlier than v2.1.166, this could happen because the pasted image remained in the conversation. Several such repeat-error problems existed in older versions, so the step to take for an image error that won't go away is to update Claude Code.